**Q: I've been experimenting a lot and want to write a little Go cleanup tool that shows my skills and deletes the ones I pick. Which calls do I need?**

Two beta methods in the Anthropic Go SDK cover this. `client.Beta.Skills.List` takes a context and `anthropic.BetaSkillListParams`, sends GET /v1/skills, and returns a page of skills typed `*pagination.PageCursor[anthropic.BetaSkill]`. Once you have chosen a skill, pass its ID to `client.Beta.Skills.Delete` along with `anthropic.BetaSkillDeleteParams`. That sends DELETE /v1/skills/{skill_id}, and the result is a `*anthropic.BetaDeletedSkill`, not a `*anthropic.BetaSkill`.

```go
page, err := client.Beta.Skills.List(ctx, anthropic.BetaSkillListParams{})
if err != nil {
	return err
}

deleted, err := client.Beta.Skills.Delete(ctx, skillID, anthropic.BetaSkillDeleteParams{})
if err != nil {
	return err
}
_, _ = page, deleted
```